A 404 from List Plugin Versions in the Claude Plugins API can mean that a parent-wide `read:org_audit` or `read:compliance_org_data` key named an organization outside its parent's children. It can also mean the named organization lacks the Plugins API, which only Claude Enterprise organizations without HIPAA readiness have. A 400 can instead signal a format problem, where the organization was given as something other than a UUID or an ID prefixed `org_`. These errors trace back to the `organization_id` query parameter.